An attach request in the Claude Tag API returns the existing Bundle target when the Bundle is already attached to that same Slack channel or workspace. A Bundle is a named set of access for Claude, and a Bundle target is the record of one attachment. The behavior holds for channels and workspaces alike. The API is in beta, with access limited to Claude Enterprise organizations.